**I chose Remove this scope on a channel and now Claude Tag has gone quiet there. Did I break something, and how do I get it back?**

Nothing is broken. If you run Claude Tag, the Claude app for Slack channels, with Claude off by default on the **Slack** page, then a channel whose scope has been removed inherits that off setting. Removing the scope therefore turns Claude off in the channel as well as deleting its transcripts and memory. Bringing Claude back takes two actions on the **Channels** tab under **Claude's access**: set the channel up again, and then turn on the channel's **Enable Claude Tag in this channel** switch.